**Q: If someone adds an `apiKeyHelper` to their settings mid-session, Claude Code drops sec-default at the next reload, doesn't it?**

No. sec-default, the built-in mod that keeps an organization's policy out of reach of user-installed plugins, stays seated until the session ends once the machine's managed settings, the plan or the HIPAA mod has seated it. A plan that reads differently at a later reload does not unseat it, whether the cause is an `apiKeyHelper` that appeared in a person's settings or another sign-in. What still decides at every reload is the organization's own `prependPlugins` list in managed settings. The exception is a Cowork cloud session that asks its organization for its managed settings, where a list that leaves sec-default out does not unseat it.